**The GDPR as summarized in the `compliance-check` skill**

The `compliance-check` skill in Anthropic's Legal Productivity Plugin (GitHub repository anthropics/knowledge-work-plugins) includes an overview of the General Data Protection Regulation (GDPR) for in-house legal teams. The skill does not provide legal advice, and it asks that current requirements be verified with authoritative sources.

Scope comes first in the overview. According to the skill, the GDPR applies to the processing of personal data of individuals in the EU/EEA, and the location of the organization doing the processing does not change that.

Each processing activity then needs a lawful basis that has been identified and documented. The skill names six: consent, contract, legitimate interest, legal obligation, vital interest and public task. A related documentation duty is to maintain Article 30 records of processing activities.

Two further obligations depend on conditions. A data protection impact assessment (DPIA) is required for processing that is likely to result in high risk to individuals. A Data Protection Officer (DPO) must be appointed if required, and the skill gives three such cases: a public authority, large-scale processing of special categories, and large-scale systematic monitoring.

Geography matters again when data moves. Although the regulation's scope follows the individuals and not the organization, the skill says that transfers of personal data outside the EEA need appropriate safeguards. The safeguards that it lists are SCCs, adequacy decisions and BCRs.